Files from yesterday's job keep turning up in today's. A video-captioning tool runs all of its agent jobs inside one long-lived container, and the developer's cleanup script sometimes misses leftovers. One oversized upload also slowed every other job that afternoon.

Claude Managed Agents has a deployment pattern for self-hosted sandboxes that fits this problem: one sandbox per session. Every session begins in a fresh sandbox, and that sandbox can have a filesystem, resource limits, and network controls of its own. A captioning job therefore works in its own files, and it can be capped separately from the others.

Managed Agents is in beta, under the beta header `managed-agents-2026-04-01`, on both the Claude API and Claude Platform on AWS. Supported models include `claude-opus-5-6`, `claude-sonnet-5-6`, and `claude-haiku-5-5`.